A product manager oversees two video products, a small coaching app and a large training portal. She wonders whether both can share one vague rule for when a user is "good enough" to join.

The probe-sdk skill in the Zoom plugin for Claude advises otherwise. For the Zoom Probe SDK, which tests a user's device and network before real-time media starts, the skill recommends a readiness policy, meaning the rules that turn diagnostic results into a join decision, that is product-specific and versioned. Its example label is `policy_version=2026-02`. The policy should define explicit thresholds per output signal, `allow`, `warn` and `block`, for network, audio and video outcomes. Following that advice, she writes a separate policy for each product, gives each a version, and states in each where `allow`, `warn` and `block` fall for network, audio and video.